An IT lead at a school district, Omar, has just put Claude Tag to work answering requests in the staff help channel. He is accountable for the policies, and he wants to know that the replies teachers receive match what the policies say.

The practice for the first weeks is a spot check by the owner. Omar reads some of Claude's answers, opens the article linked in each one, and compares the answer with the policy. He does not need to read every reply; some of them are enough for this check. When he finds one that does not match, for example a reply about loaner laptops that differs from the article's wording, he corrects Claude in that thread, where the answer was given.